# Decision guide: hold a `wait` call or answer it now?

With async tools on the Claude Messages API (no beta header of their own), a call answered with `status: "running"` gets its output later as a late result. When Claude has nothing to do or say until then, it calls the wait tool, declared in `tools` as `wait_20261101`. The response has `stop_reason` `tool_use`, as for any tool that your application runs:

```json
{ "type": "tool_use", "id": "toolu_02", "name": "wait", "input": { "timeout_seconds": 120 } }
```

Holding this call means not answering it yet. No request or connection is open meanwhile, because the response has already come back.

**Is any call running?** If none is, answer immediately, since nothing can arrive.

**Does the response call another tool as well?** Answer immediately here too. All calls in a response are answered by a single message, so a hold would postpone the other tool's first result. Server tool calls and MCP connector calls that have no result count as other calls.

**Neither case applies?** Hold until the earliest of three events: a running call has a result to send, the user writes, or the time limit passes.

The limit is the lower of the optional `timeout_seconds`, which Claude sets for that one wait, and the tool's `max_wait_seconds`. The API acts on neither. If both are absent, the wait is unbounded, so consider a limit of your own.

Anthropic recommends these answers, which the API doesn't check:

| Your message | `content` |
| --- | --- |
| Includes a late result, running or final | `A result arrived.` |
| No late result, a call left running | `No news. The wait ended after {seconds} seconds.` |
| No late result, no call left running | `No call is running.` |

Replace `{seconds}` with the whole seconds held, or `0` for an immediate answer.